A data analyst copied a colleague's command for summarizing log files and got a `--bg and --print conflict` message from Claude Code, which v2.1.198 and later print. He kept `-p` because he believed the prompt needed a flag in front of it.

The fix depends on what he wants. For a background session that he attaches to later with `claude agents`, he drops `-p` or `--print`. Nothing has to replace it, since `--bg` takes the prompt as its positional argument and this is the complete command:

```bash
claude --bg "summarize yesterday's log files"
```

If he would sooner see the summary printed, with no background session created, he drops `--bg` and runs the prompt non-interactively:

```bash
claude -p "summarize yesterday's log files"
```